**Reference card: streaming names in each Anthropic SDK**

Two names matter when an Anthropic SDK streams a Claude Messages API response and returns it whole. The *streaming call* opens the stream of server-sent events. The *accumulation helper* collects every event into a complete `Message` object.

| SDK | Streaming call | Accumulation helper |
|---|---|---|
| Python | `.stream()` | `stream.get_final_message()` |
| TypeScript | `.stream()` | `stream.finalMessage()` |
| Ruby | `.stream()` | `stream.accumulated_message` |
| Go | `.NewStreaming()` | `message.Accumulate()` |
| Java | `.createStreaming()` | `MessageAccumulator` |
| C# | `.CreateStreaming()` | `.Aggregate()` |
| PHP | `->createStream()` | `MessageAccumulator` |
| Rust | `.create_stream()` | `.accumulate()` |

**Easy confusions.** Java and C# differ only in the capital letter of the streaming call, yet their helpers have nothing in common. Java and PHP share the helper name `MessageAccumulator` while their calls end differently, in `Streaming` and `Stream`. The three SDKs that use `.stream()` have three distinct helper names.

**What the helper returns.** The accumulated `Message` is identical to the result of the ordinary non-streaming request. That request is `client.messages.create()`, written as `client.Messages.New()` in Go, `client.messages().create()` in both Java and Rust, `client.Messages.Create()` in C#, and `$client->messages->create()` in PHP. Code that reads one result can read the other.

**Range of options.** The Python and TypeScript SDKs each offer multiple ways of streaming, and Python permits async streams as well as sync ones. In PHP, streaming is provided through `createStream()`.